# Where is the call? Late results with and without a message thread

In the Claude Messages API, a late result is a `tool_result` block that follows an earlier result of the same async tool call. The API has to match its `tool_use_id` to an async call. When it can't, the request fails with the 400 error ``unexpected `tool_use_id` found in `tool_result` blocks``.

Begin every investigation the same way: scan `messages` for a `tool_use` block with an `id` equal to that `tool_use_id`. Finding one tells you that the call's first result was final, so the call was never async and the late result has to go. Finding none leaves three explanations. A wrong ID is the simplest, and you correct it. The other two depend on who holds the history.

**A message thread contains the call.** The search comes up empty because the call lives in the thread. Here the order of blocks matters: in the first message of the continue request, the late result has to precede any text. A message that opens with "The export finished" and lists the result second needs those two blocks swapped. On a thread, a request that sends a result can also get a separate 404 error, `thread_not_found`.

**Your application sends the history, and part of it is missing.** Trimming old messages, or dropping everything before a `compaction` block, can remove the messages with the call. Put them back from your own copy, and include the call together with its results. If no copy exists, drop every result of that call.